**Which rules apply to a public listing**

Helen manages releases for a small company that makes classroom scheduling software. An engineer has asked her to approve a public listing for their Claude plugin, and she wants to read the rules the company would be held to before she agrees.

Two documents govern every plugin in Anthropic's directory, and each listed plugin must comply with both:

- the Anthropic Software Directory Terms, at https://support.claude.com/en/articles/13145338-anthropic-software-directory-terms
- the Anthropic Software Directory Policy, at https://support.claude.com/en/articles/13145358-anthropic-software-directory-policy

The requirement covers every plugin in the directory. Helen can review both documents against the scheduling plugin before her engineer submits it from GitHub through the developer portal at claude.ai/directory/manage.